**Q: The field is called `clear_at`, so I assumed I'm supposed to clear that system message out of my history once the user replies. Correct?**

**A:** No, keep it. On the Claude API, adding `"clear_at": "next_user_message"` to a `system` entry in `messages` makes it a turn-scoped system message. Its instruction to Claude lasts until the next user message, and the entry itself remains in your history afterward.

```python
messages.append(
    {
        "role": "system",
        "content": "Say in a few words what you're doing, then continue.",
        "clear_at": "next_user_message",
    }
)
```

Leaving every such entry in place has two benefits: the prompt cache keeps matching, and thinking blocks that come later stay valid. The feature is in beta, and Anthropic's Python example enables it with `mid-conversation-system-clear-at-2026-08-21` in `betas`.